**What `503` can do to Claude Tag Bundle events**

`503` from the beta Claude Tag API (Claude Enterprise only), on a request that changes a Claude Tag Bundle, means the Activity Feed might not match what was stored. The mismatch depends on the part being changed:

* Repositories: an event can appear whose list of repository changes is empty.
* Plugins: there might be no event.
* Credentials and domain entries: events can appear even if nothing was stored.

Read the Bundle's repository lists, plugin list, credential list or domain entries to check.